At a public library, the developer of a catalog cleanup helper fills every field of the start-a-run request with placeholder values, afraid that a blank will cause a rejection. Most of those placeholders are unnecessary. In Claude Managed Agents, a session is a running instance of an agent inside an environment, and creating one takes nine possible parameters, of which just two are required: `agent` (a previously created agent) and `environment_id` (the template for the container where tools execute). The smallest call in the TypeScript SDK is:

```ts
const session = await client.beta.sessions.create({
  agent: agent.id,
  environment_id: environmentId,
});
```

`title`, `resources`, `initial_events`, `vault_ids`, `budget`, `async_tools` and `metadata` may all be left out. Omitting some of them is permanent for that session, though: `vault_ids` and `async_tools` are create-only, and a `budget` cannot be added afterward.